# Quality Standards for Charts in the Initiating-Coverage Skill

The initiating-coverage skill, part of the equity-research plugin in Anthropic's `anthropics/financial-services` repository, produces the charts for an equity research report in Task 4 (Chart Generation). Its workflow file, `task4-chart-generation.md`, holds those charts to checklists for visual quality, data accuracy and formatting.

**Visual quality.** Resolution must be at least 300 DPI (dots per inch). The color scheme should look professional and stay the same from one chart to the next. Text has to be clear and legible, and no font may be smaller than 9pt. Each image keeps a proper aspect ratio so that nothing is distorted, and it shows no pixelation or artifacts.

**Data accuracy.** The numbers in a chart must match their origin, which is the financial model built in Task 2 and the valuation built in Task 3. Units and labels have to be right, whether the figures are in $ millions or in percentages. The checklist also asks for an appropriate scale and range, for time periods that are consistent across charts, and for calculations that have been verified.

**Formatting quality.** Styling is consistent across the whole set. Figures are numbered sequentially, titles and captions are clear, and the overall appearance is professional. Every chart, without exception, carries a source citation.

The task's success criteria connect the second and third checklists. A successful chart package includes proper figure numbers and source citations, and it is "accurate and auditable to source data (model/valuation)". A margin chart, for instance, needs both figures that agree with the model and a citation on the chart itself.